A warm prompt cache in a parent agent does nothing for a nested loop that the parent launches. On the Claude API, that nested loop opens with a new prefix of its own, separate from the parent's cached one. Anyone moving a heavy, self-contained step into such a loop, known as a subagent, is therefore trading two things against each other: bulky tool results kept out of the parent's context, and a prefix that begins without the parent's cache.